With the Claude Code Analytics API, an organization that uses the Claude Platform gets Claude Code productivity metrics for each user, reported daily. The metrics cover sessions, lines of code, commits, pull requests, tool acceptance, and estimated cost by model. This API belongs to the Admin API, and requests to it use a Console Admin API key.